`/ultrareview` and `claude ultrareview` are the Claude Code commands whose wait time for long-running cloud reviews was extended in version 2.1.260. From that release, they wait up to 45 minutes. The previous limit was 30 minutes, and the change applied to both forms of the command.